**Tracing one request into an EFS Transcript on Claude Platform**

An inventory assistant built on Claude Platform serves a customer who holds their own Enterprise Frontier Safeguards (EFS) bucket. One request leads to a Safety Case, a record that the customer's team can read, so the bucket receives a Transcript, a readable copy of prompts and responses. Here is where each part of that exchange ends up.

| Part of the exchange | In the Transcript? |
|---|---|
| The platform's system prompt | No |
| The definition of a stock-lookup tool | No |
| An MCP server definition | No |
| The output schema | No |
| The question the user typed | Yes |
| A paragraph the platform prepended to the user message | Yes |
| Claude's call to the stock-lookup tool | Yes |
| The result the tool returned | Yes |
| Claude's response | Yes |

Two contrasts deserve attention. A tool's definition is omitted, while each call to the tool appears together with its result. Likewise, instructions placed in the system prompt are omitted, while the same words inserted into a user message are shown. The four omissions are stated for Claude Platform.

A "No" in the table does not make that text confidential. The platform's prompts and instructions are also stored in the bucket as Sealed Safety Data, which is encrypted and unreadable to the customer's team. Even so, a customer who holds the bucket and also sends requests might infer text that the platform adds, including the system prompt, tool definitions, and tool results, and that can happen with no Safety Case at all. Secrets belong in none of that text.